After two weeks of focus groups about a new banking app, a junior researcher faces a stack of transcripts and handwritten notes. She worries that the one remark that explains everything is somewhere on page forty and that she will miss it. Anthropic's case study on Quillit, a Civicom research product that uses Claude, describes exactly this problem. For qualitative market researchers, it says, conducting in-depth interviews and focus groups, transcribing, analyzing and reporting data is immensely time-consuming. The risk it names is that critical insights get buried in transcripts and notes. Quillit addresses this by using Claude to summarize interview transcripts and to let researchers ask specific questions about their data.